**If Anthropic runs the system that logs Anthropic's own access, how do I know the events weren't altered afterward?**

Access Transparency events are designed to be tamper-evident through a transparency log, which is in beta. Your organization's transparency log is a signed, append-only record, and you can verify it independently of Anthropic's serving systems.

Timing determines which events get this protection. Each event recorded after your organization's transparency log is created is also committed to that log, so the guarantee starts at the log's creation. The log is an addition to normal delivery: the events, such as the `anthropic_access` activities written when an Anthropic employee views your covered content, remain accessible through the Compliance API Activity Feed.